**Welcome note to a new teammate: how we call Claude API betas**

You will find the word "beta" in several of our Claude API calls, so here is what it means before you change any of them. A beta header gives a request access to experimental features and new model capabilities that have not yet become part of the standard API. The access comes with conditions. A beta may get breaking changes (with notice), may be deprecated or removed, may have its own rate limits or pricing, and may be missing from some regions.

On the wire, opting in takes one extra line, the `anthropic-beta` header, whose value is the name of the beta:

```http
POST /v1/messages
Authorization: Bearer YOUR_API_KEY
anthropic-version: 2026-10-21
anthropic-beta: BETA_FEATURE_NAME
content-type: application/json
```

Please don't guess what replaces `BETA_FEATURE_NAME`. Each feature's documentation gives the exact name to send.

Our Python code never writes that header, because the Claude client SDK sends it. Calls go through the SDK's beta namespace, `client.beta`, with the names passed in `betas`. This call turns on the context editing beta, which is named `context-management-2025-06-27`:

```python
client = Anthropic()

response = client.beta.messages.create(
    model="claude-opus-5-6",
    max_tokens=1024,
    messages=[{"role": "user", "content": "Hello, Claude"}],
    betas=["context-management-2025-06-27"],
)

print(response.content)
```

If you end up in a service written in another language, the same two pieces are spelled differently. The namespace is `client.Beta` in C# and Go, `client.beta()` in Java and Rust, and `$client->beta` in PHP. Beta names go in `Betas` in C# and Go, through `.addBeta()` in Java, and through `.add_beta()` in Rust.